Amara is a bookkeeper whose client spreadsheets and PDF statements all sit on her laptop's drive. She usually has claude.ai open in a browser tab and wonders whether that is the right place to hand Claude a job involving those local files.

For this work she should use Claude Cowork in the Claude desktop app. Cowork, which takes on whole tasks across files and connected tools, can be started from either claude.ai or the desktop app, but the desktop app is the one to use whenever the work involves files on the computer. Amara opens the desktop app and signs in, selects the Cowork tab if her home page has one (or starts a new conversation if not), and chooses Work in a folder in the chat bar to pick the client folder.